**An old internal guide says my upload folder must be called exactly what the Skill is called. True today?**

That rule applies only when the request sends the `skills-2025-10-02` beta header. In that case the files of an Agent Skill have to sit inside a top-level directory whose name matches the Skill's `name`.

The current Claude Skills API, used without the header, lets `SKILL.md` (the file whose frontmatter holds the Skill's `name` and `description`) sit at the root of the upload. The choice doesn't affect the result, since the stored paths are the same either way. Your guide describes the beta, so update it once your uploads stop sending the header.